Priya maintains a small collection of Claude plugins for her agency, and she wonders why one Zoom skill never shows up among the commands she can type. The skill is `zoom-meeting-sdk-web-component-view`, part of the partner-built Zoom plugin in Anthropic's knowledge-work-plugins GitHub repository. Its frontmatter sets `user-invocable: false`, so it is reached through trigger phrases instead:

```yaml
user-invocable: false
triggers:
  - "meeting sdk component view"
  - "zoommtgembedded"
  - "zoomapproot"
  - "custom meeting ui"
```

The full list also includes "embeddable meeting ui" and "custom zoom meeting ui". What the skill covers is Zoom Meeting SDK Web Component View, a set of embeddable Zoom meeting components with a Promise-based API. Mentioning `ZoomMtgEmbedded` or a custom meeting UI matches its triggers.